**My hooks don't fire in a Claude Desktop SSH session**

*I've got Claude Code hooks defined in `~/.claude/settings.json` on my Mac, and they call little scripts I wrote. On my remote dev box, connected through Claude Desktop, none of them run. What did I miss?*

Claude Desktop leaves the hooks and settings in your computer's `~/.claude/settings.json` where they are; it doesn't copy them to the remote machine of an SSH session. Move them over yourself:

1. Copy the hooks and settings into `~/.claude/settings.json` on the remote machine.
2. Copy the hook scripts to that machine as well.
3. Update the script paths in your hooks to match the scripts' new location.
4. Start a new session.